**Q: Most reliable way to keep a page of mine out of Claude's web search answers?**

Take it off your site. Removing the content from your own website is the best way to ensure it won't appear in Claude outputs when Claude searches the web, and the method works for all content types. Site owners do have other options, such as password-protecting files, disallowing Anthropic's bots, or blocking images and video with robots.txt rules, but Anthropic identifies removal as the best one. If you have an outdated product page you no longer need online, deleting it from the site is the step to choose.